**`claude --bg` exits on a mistyped option**

Luis has a shell alias that launches Claude Code with `--bg`, and he had typed two options run together as `-c-verbose`. After an update the alias exited with an error.

Claude Code 2.1.359 (January 5, 2027) changed `claude --bg` to exit with an error on arguments that it could misread. Examples of such arguments are:

- joined options such as `-c-verbose`
- a `--resume` value that starts with a dash
- piped text that is one dash-led word

The fix for Luis is to type the options apart:

```
claude --bg -c --verbose
```

If another of his scripts hits the same error, he checks whether the `--resume` value or the piped text begins with a dash.